Claude Team and Enterprise accounts, including those on Claude for nonprofits pricing, are not used for model training by default: Anthropic's default is to leave data from these accounts out of training. Further detail on data handling is available in Anthropic's Privacy Center and Trust Center.